Short-term API keys are a second way to authenticate to Claude Platform on AWS, the Anthropic-operated Claude service on AWS infrastructure. They are meant for cases where SigV4, the AWS request-signing scheme, isn't practical, such as a browser or a simple script. A developer mints the key with the token-generator package for the language in use and then passes it to the client as `api_key`.